**How to create and change the agent in the Sentry × Claude Managed Agents quickstart**

These steps apply to the Sentry triage example for Claude Managed Agents, Anthropic's hosted runtime in which an agent and a sandboxed environment are defined once and then run in sessions.

1. **Use the right repository.** The example is no longer kept in anthropics/claude-cookbooks, where its path was `managed_agents/sentry`. Look for it in Claude Quickstarts, at `claude-quickstarts/managed-agents/sentry`. The directory name has a hyphen in the new path and an underscore in the old one.

2. **Read the definitions.** Three resources, the vault, the environment and the agent, are described in YAML files that match `agents/sentry-triage/*.yaml`.

3. **Choose the model.** Set `model` in `agents/sentry-triage/agent.yaml`. The `COOKBOOK_MODEL` override that the cookbooks version offered was removed in the move, so the YAML file is the place to make this choice.

4. **Create the resources.** The vault, environment and agent are created with the setup script and the `ant` CLI:

```
./agents/setup.sh
```

5. **Change the agent later.** Edit the agent's YAML in `agents/sentry-triage/`, then run the same script again:

```
./agents/setup.sh
```

Re-running `./agents/setup.sh` does two jobs. It applies the edit to the agent, and it also re-pins the deployment to the new version of that agent. An edit to the YAML is therefore followed by a run of the script, whether the edit concerns `model` or another part of the agent's definition.